**First steps toward managing Claude Desktop from a browser**

Kwame has just taken over desktop administration at a publishing house that runs Claude Desktop on Google Cloud. His director has approved trying web-based management of the app and wants to know by Friday what the first steps are.

There are two, in order, for the Enterprise Admin Console, the optional web console for Claude Desktop on third-party clouds that Anthropic announced in beta on September 8, 2026:

1. Ask the organization's Anthropic representative.
2. Sign in at claude.ai/admin-settings.

The request comes first because the console is for organizations on third-party clouds once Anthropic sets up an organization for their deployment. After signing in, Kwame can set the inference method, MCP servers, plugins, users, and role-based access, and each employee's app gets its settings when that employee signs in.